# Proposal review: routing summaries and easy turns to another model

**Proposal.** A support agent on the Claude API uses on-demand compaction (beta `compact-2026-09-04`), which replaces older messages with a signed `compaction` block while recent turns are kept. The team wants a second model to write the summaries and to answer simple follow-ups.

**Summaries on the second model: rejected.** A compaction request belongs on the conversation's own model. There is also a lasting cost if the second model lacks preserved thinking, the mechanism that verifies replayed `thinking` blocks. Thinking in the kept turns verifies only when every compaction request since that thinking was produced ran on a model with preserved thinking. One summary written by a model without it ends verification for that thinking.

**Follow-ups on the second model: approved with a condition.** The block itself is portable, and any model that supports the beta accepts it. Acceptance says nothing about the reasoning, though. The kept turns' thinking verifies only on a model able to read it, so confirm that the second model reads blocks from the first before counting on that reasoning.

**Gap found during review.** The agent raises effort for escalated tickets with a per-message effort level. When the message that set the level falls inside the summarized range, the setting is lost. Turns then run at the request's top-level `output_config.effort` until a later message sets a level, and at the model's default when no top-level value is given. The agent currently leaves it unset, so an escalated ticket would fall to the default of whichever model serves the turn. Set `output_config.effort` explicitly, or set the level again in a later message.